Listing only the direct children of a path prefix in a memory store takes the value `1`, in which case memories further down are grouped into `memory_prefix` items. Listing everything beneath the prefix takes `0`, the default. In the Anthropic Terraform provider, this number is the `depth` field of `find_one_by` on the `anthropic_beta_bedrock_memory` data source, and it is measured from that attribute's `path_prefix`.

```hcl
data "anthropic_beta_bedrock_memory" "children" {
  memory_store_id = "memstore_..."
  find_one_by = {
    path_prefix = "/notes/"
    depth       = 1
  }
}
```